"There's no project here to write release notes for," reports an agent that a smart-home vendor's developer is trying on a test machine. The developer attached the firmware repository to the session, and his client showed no failure.

He started the worker with `ant beta:worker poll`, the local-experiment worker for a self-hosted Claude Managed Agents server. That worker doesn't clone a session's repositories. The session runs without them, and the client gets no error, so nothing signals the missing code.

The same worker has two other limits. It holds the environment key, which the server accepts for every session in the environment, and it runs every session's tools in one process. It is therefore for local experiments and nothing else.

For anything beyond a local experiment, he starts one container for each session and runs `ant beta:worker run` in it, without passing `ANTHROPIC_ENVIRONMENT_KEY` into that container.